**Audit procedure: working out which Claude API version a PHP codebase uses**

Suppose a team lead asks whether each of your PHP applications is on Claude API version `2026-10-21`. An API version is attached to every request that goes to the Claude API, and with the Anthropic PHP SDK you can answer the question from the installed package.

**Step 1. Find the installed release.** Look up the version of `anthropic-ai/sdk` among the application's Composer dependencies and note the major version, the first number.

**Step 2. Apply the SDK's rule.** The major version fixes the API version: requests carry the one that was current when that major version came out.

**Step 3. Compare with 1.0.0.** No release before 1.0.0 uses `2026-10-21`, since 1.0.0 is the first that does.

| Application | Installed SDK | On `2026-10-21`? |
|---|---|---|
| Helpdesk bot | A release earlier than 1.0.0 | No |
| Invoice tagger | 1.0.0 | Yes |

**Step 4. Record the fix.** For the helpdesk bot, the action item reads "upgrade the SDK to 1.0.0." Picking up a newer release within the old major version would not close the item, because a new API version is reached by moving to a new major version.

**Step 5. Attach references.** Give whoever does the upgrade the two locations of the package:

- Packagist page: `https://packagist.org/packages/anthropic-ai/sdk`
- GitHub repository with the SDK's code: `https://github.com/anthropics/anthropic-sdk-php`